Claude for Healthcare, the single plugin for healthcare work in the GitHub repository anthropics/healthcare, is provided under Anthropic's terms of service. The License heading of the repository's README carries one sentence on the matter, "Provided under Anthropic's terms of service," and that statement names no other license for the plugin.